`uprof_` is the prefix of a Claude Platform user profile's ID, and that ID should be stored when you create the profile. Later management requires it, along with credentials for the organization that created the profile; use the ones you created it with. With both in hand, you can check whether Anthropic has restricted or banned the profile, update it when details change (a company rebrand, for instance), and delete it when the end customer leaves or asks you to erase their data.